**Moving my approval hook out of a skill's header is just cut and paste, isn't it? Same hook, same behavior?**

The hook stays the same, but when it runs changes. In the header (the `hooks` key of the frontmatter), it applies only after the skill or sub-agent starts. Once you move it to the plugin's `hooks` directory or to a settings file on the host, it runs in every session that loads it.

So check exactly what the hook approves before you move it. The move is needed because Claude Desktop 19.9903.1 or later doesn't let a header hook of a skill, slash command, or sub-agent approve a tool call in Auto mode.